**Q: Binder Gauntlet missed atezolizumab, durvalumab and KN035 because the predictors couldn't fold them, right?**

The back-tests page reads it differently: the misses look like docking misses, not folding misses. In the fast ESMFold2 configuration, the missed single-chain Fvs (linked antibody variable regions) had binder pLDDT, a chain-confidence score, of 0.86–0.89, against 0.89–0.91 for the recognised ones. That average is dominated by framework β-sheet and is silent about the loops. KN035 came in lower, at 0.77–0.79, and 0.50–0.64 on Protenix. The missed binders were simply not placed on PD-L1: best-seed ipTM ran 0.19–0.69 across programs, and the interface-confidence score ipSAE never rose above 0.28.